Moving-day customers chat with a removal firm's C# assistant, and dispatch wants Claude to check the forecast at the destination. The developer must state that the lookup takes one piece of text, a city, and that it can't be skipped. He tried putting plain strings in a dictionary, which doesn't fit the expected type.

For the C# SDK's tool runner (beta), which executes tools when Claude calls them, parameters are declared in an `InputSchema`. Its `Properties` dictionary maps each parameter name to a `JsonElement`, built from an anonymous object with `JsonSerializer.SerializeToElement`. `Required` lists the mandatory names:

```csharp
InputSchema = new InputSchema
{
    Properties = new Dictionary<string, JsonElement>
    {
        ["location"] = JsonSerializer.SerializeToElement(
            new { type = "string", description = "The city and state, e.g. San Francisco, CA" }
        ),
    },
    Required = ["location"],
},
```

This block goes inside the `BetaTool` that is the tool's `Definition`, with `using System.Text.Json;` at the top of the file.